**What happens to my voice recording after I dictate to Claude in Outlook?**

*Just curious: is the audio kept anywhere once my words have been turned into text?*

It isn't kept. When you use dictation in Claude for M365, your audio is streamed to Anthropic so that it can be transcribed, and it is not retained after transcription. What remains is the resulting text in your composer, the chat input where you write prompts. The audio does leave your computer, because no transcription happens on the device itself. This describes dictation wherever it's available: the desktop versions of Excel, PowerPoint, Word, and Outlook, in organizations using direct Claude authentication.